To manage a fleet of Linux machines from one place, Ingrid plans to keep the file that caps unattended Claude work on a group-writable network share. On some machines, SSH logins start inside a container.

The time limit for Claude Desktop SSH remote sessions (Claude Desktop 6.6395.0 or later on each device) rules out that layout. Root must own `/etc/claude-desktop-ssh/settings.json` and every folder above it. Other accounts must be able to read them but not write to them, as with mode `0644` on the file and `0755` on the folders. The file and those folders must be on the machine's own disk or in the container's image, not on a network share. Where SSH logins start in a container, Ingrid writes the file in that container's own `/etc`. If these conditions aren't met, no new Claude Code engines start on the host until root fixes the file.